`managed-agents-2026-04-01` is the beta header for Claude Managed Agents, and it covers the operational calls for self-hosted sandboxes: reading queue depth, stopping sessions and stopping workers. These operations are in beta on the Claude API, on Claude Platform on AWS and on Claude Models on Google Cloud (Anthropic managed). The Google Cloud platform carries one condition: you write the worker yourself, and that worker calls the Environments Work endpoints.